Wei works in a WSL distribution and copies a teammate's command for launching Claude Code with a prepared prompt. The shell answers that `xdg-open` isn't found.

The command opens a Claude Code deep link, which is a `claude-cli://` URL that starts Claude Code in a new terminal window. On Linux, `xdg-open` hands that URL to the registered handler. The tool is part of the `xdg-utils` package, which minimal server images, containers, and WSL distributions often leave out.

Wei should install `xdg-utils` with the distribution's package manager and then repeat the command, for example:

```bash
sudo apt install xdg-utils
xdg-open "claude-cli://open?repo=acme/payments&q=review%20open%20PRs"
```

When it works, a new terminal window opens with Claude Code running and the prompt pre-filled. If the command now runs but nothing opens, `xdg-open` may have no desktop environment to dispatch to, or the `claude-cli://` handler may not be registered yet.